**The probe stopped after printing its plan**

An engineer points the preserved-thinking probe at recorded Claude Opus 5.5 conversations, sees a plan on screen and gets no results from the Claude API. That outcome is by design. Replays on `/v1/messages` are billed, and this Python script, `drop_block_probe.py`, transmits nothing until it is explicitly allowed to. The permission is the `--yes` flag, as in this `drop_block` replay:

```text
python3 shared/preserved-thinking-migration/drop_block_probe.py captures/ --yes --json probe.json
```